**Medium freedom in skill-creator**

Medium freedom is the middle of the three levels of specificity (high, medium and low) set out by the skill-creator skill in Anthropic's financial-services repository. At this level a skill gives Claude pseudocode or scripts with parameters. The guide recommends it when a preferred pattern exists, when some variation is acceptable, or when configuration affects behavior.